**How do I get the Claude Code holiday stickers? I only just started a trial.**

Trials qualify. Claude Code's 2026 holiday letter offers a free sticker pack with Pro, Max, Ultra or Team, including trials and new subscribers. Brilliant, a separate company, takes the orders and ships the packs, so you enter your address on Brilliant's site under its terms. Order by January 3, 2027. The limit is one per person, you must be 18 or older, and the offer lasts while supplies do. Packs ship only where Brilliant ships. The offer is void where prohibited, has no cash value, and Anthropic can end it at any time. Recipients follow their own employer's gift rules.